A product engineer is building a quality test for a meeting-notes summarizer that uses Claude. A previous test went unused because someone picked the transcripts and the scoring rule without asking her. The `/claude-api build-eval` workflow in the `claude-api` skill always includes two sign-offs that address this: one on the eval inputs and one on the grading method.

Each sign-off is a literal pause. Claude states its proposal, asks for approval and waits for a clear yes. Silence does not count, and neither does Claude's own judgment that the proposal is fine. If agreement took several rounds, Claude restates the final version in one message and confirms it once more before building on it. These two points are the only ones where she answers in prose. Other decisions are made by clicking an option.